A licensing analyst has one battery patent on her desk and two questions about it. What other patents sit close to it, and what exactly does it claim?

The Patlytics connector, a plugin in the Claude marketplace, has a read-only tool for each question. Its semantic patent search, which matches on meaning rather than keywords, can optionally be anchored to a reference patent. She can therefore give the battery patent as the reference instead of relying on a written description alone. The anchor is not required; a plain-prose description of an invention also works.

For the second question, the connector's patent lookup returns bibliographic data and the full claims. She can run that lookup on her own patent and on any of the ones the search brings back. She needs an existing Patlytics account to use either tool.